Latency is one cost to consider with JSON outputs, the Claude API structured outputs feature that sets the response format through `output_config.format`. The API compiles the JSON output schema before Claude runs, and for a large schema that step can add time to the request. Token counting works differently: it counts tokens for a structured outputs request without compiling the schema.